**`experimental.evals` in a Claude Code plugin manifest**

`experimental.evals` names a directory below the plugin root in a Claude Code plugin's `plugin.json`. The `./` prefix is optional here, so `"quality/evals"` is acceptable as written. If the value is an array, only its first entry is used. Because the key isn't a component path, the manifest's component path rules don't cover it, and `claude plugin eval` checks the value when that command runs.

```json
{
  "experimental": {
    "evals": "quality/evals"
  }
}
```